Claude Tag, the New version of the `@Claude` Slack app, has one agent identity for the team with org-level service credentials. An Owner sets it up once, and an admin sets what it can reach in each channel. The earlier Claude in Slack, called Legacy, worked per person: each user set it up individually by linking their own claude.ai account, and Claude answered as that person with their connectors.